**Q: Since OpenTelemetry logging can capture prompts and responses, is it fine to treat our collector as the place to read Cowork and Claude Code session content?**

It can hold that content, but Anthropic points you elsewhere. For retrieving what was said in Cowork and Claude Code sessions, Anthropic recommends the Compliance API, the set of `/v1/compliance/*` endpoints for audit and governance work. Its session endpoints return per-session transcripts that Anthropic retains, and you fetch them on request with a Compliance Access Key carrying the relevant scope. Those endpoints serve Claude Enterprise data only.

You're right that OpenTelemetry logging is able to record prompts and responses alongside its token, cost, and host metadata. That ability doesn't change the recommendation: when session content is the goal, build on the Compliance API.